Marcus, a contractor in his first week on a client's GitHub repository, has one thumbs-up on his pull request and can't tell whether he needs another. He also sees a colleague's pull request with a status that starts with words in parentheses.

The answer is in the check named **Claude Approvals**, which Claude Approvals adds to the pull requests it evaluates. The feature is in public beta for Team and Enterprise plans as part of Claude Ship. The check's title says what is still needed, such as **Waiting on human review from any person (1/2)**. Claude also posts a comment with the reasons.

His colleague's title begins with **(observe mode)**. That prefix means the repository's approval policy wasn't enforced when the check ran. In observe mode, the check only shows what the policy would decide.